`skills/triage/references/deploy-rollout.md` is a reference file in Anthropic's On-Call Kit (anthropics/oncall-kit) where the "proposing a ramp-down" pattern is worked out. According to the kit's README, resolution patterns like this one transfer beyond CI. Its example is a payments team, whose card-declines reference would carry a "proposing a ramp-down" block following the worked pattern. In the kit, Claude proposes such steps and a human carries them out.